Removing a user from an Enterprise Admin Console organization makes Anthropic revoke that person's Claude Desktop sign-in to the organization. A running app isn't interrupted, and the user's access to the organization's inference provider, which serves model requests in Claude Desktop 3P, doesn't end. To stop model requests from an app that is still running, an administrator must also end the user's access at the provider or the identity provider.